**Q: Qodo Skills rules: all mandatory, or are some optional?**

Some are optional. The coding rules that the Qodo Skills plugin fetches from the Qodo platform for use in Claude Code are organized by severity, with three levels. ERROR is the mandatory level. WARNING marks rules that are recommended. RECOMMENDATION marks rules that are optional. The labels are easy to mix up, because the level described as "recommended" is WARNING, while the level actually named RECOMMENDATION is the optional one. Of the three, only rules at the ERROR level are mandatory.